A game studio on Claude Enterprise wants a script that finds its claude.ai projects, reads the studio's reporting categories and writes a budget code onto each project. The tools programmer needs to tell the primary owner exactly which permissions the credential should carry.

The script works with project tags, a beta Claude Enterprise feature that labels claude.ai projects so reports can group usage and cost. It calls the project tag endpoints with an Enterprise Admin API key, and the scopes follow the kind of request:

- `read:project_tags` covers `GET` requests.
- `write:project_tags` covers `POST` requests.
- `read:analytics` is needed if project IDs will come from the Analytics API.

Since this script reads, writes and plans to take its project IDs from the Analytics API, the programmer asks for all three. He asks for them together, because a scope can't be added to an Admin API key later.